Alumni answer a reunion invitation in rambling paragraphs, and somewhere in each is a current email address. A university club's PHP developer wants Claude to extract it into a typed object and asks what the class should look like.

Structured outputs is the stable Claude Platform feature that gives Claude a JSON schema for its reply. The PHP SDK derives that schema from a class with a set pattern:

```php
use Anthropic\Lib\Attributes\Constrained;
use Anthropic\Lib\Concerns\StructuredOutputModelTrait;
use Anthropic\Lib\Contracts\StructuredOutputModel;

class Profile implements StructuredOutputModel
{
    use StructuredOutputModelTrait;

    #[Constrained(format: 'email')]
    public string $email;
}
```

The class implements `StructuredOutputModel` and pulls in `StructuredOutputModelTrait`. Each field is a typed public property, and a `#[Constrained]` attribute sits directly before the property that it applies to. Here the PHP `string` type maps to a JSON Schema `"string"`, and `format: 'email'` is sent in the schema for the API to enforce. Since `$email` is not nullable, it becomes a required field.